A field sales representative named Devon spends mornings at an office computer, afternoons on the road with only a phone, and some evenings in a web browser at a hotel. He assumed that long jobs with Claude would tie him to one kind of device, so he has been saving them for office days.

That restriction is unnecessary. Claude Cowork, where people collaborate with Claude on shared workspaces and long-running tasks, can be used on web, desktop, and mobile. Those three platforms cover the places where Devon works: desktop at the office, mobile between client visits, and web at the hotel. The Claude Help Center article "Use Claude Cowork on web, desktop, and mobile" is the guide to using it on these platforms.